A finance director wanted the marketing team's Claude spending capped separately from engineering's, and proposed giving marketing its own Claude Enterprise organization to do it. That split isn't needed. Separate spend caps, different connector settings, or a stricter posture for one unit are handled with groups and roles inside a single organization, the boundary around members, groups, settings, and data.

Consider Pluto, an example company with five business units, one Anthropic contract, one identity provider, and no requirement to keep any unit from the others' data. Its regulated Payments & Trust unit needs tighter controls than the rest. Pluto still runs one organization and gives that unit its tighter controls through groups and permissions. The director's marketing cap is the same kind of group-and-role work.